**Q: Our UI has an effort slider and a separate "thinking off" checkbox for Claude Opus 5. Which combinations are legal, and can we show the raw reasoning?**

Every slider position works with thinking on, since Claude Opus 5 supports the full effort ladder through `max`. Thinking is on by default: omitting `thinking` runs adaptive thinking, and sending `thinking: {type: "adaptive"}` is equivalent.

The checkbox needs a guard. `thinking: {type: "disabled"}` is available only at effort `high` or lower. Paired with `xhigh` or `max`, it returns a 400, so grey out the checkbox at those two levels.

As for display, you can't show the raw reasoning, because Opus 5 never returns raw thinking tokens.